**Claude Code closes before the prompt appears**

Priya, a new backend engineer at a logistics company, opens Claude Code on her work laptop without having chosen a model. It exits at startup, and she assumes the install is broken.

The cause is her organization's managed settings, the policy that administrators deploy for Claude Code. A session like hers starts on the Default option, which resolves to a specific model and can step down to other models when that one is blocked. If the managed settings block the model that Default resolves to and also every model it could step down to, Claude Code exits at startup instead of running a blocked model.

The printed message depends on which setting is responsible: a `deniedModels` list, or an `availableModels` list with `availableModelsMatch` set to `"exact"`. Priya sends the message to her administrator, because her own settings files can't widen either managed list.